**An onboarding script gets 400 each time it invites a new hire**

Check how accounts are created in the Claude Enterprise organization. If the identity provider adds users on its own, the Admin API refuses to create invites and answers with status 400, even when the key has the right scope. Two setups count as automatic provisioning here, JIT and SCIM, and an organization running either of them cannot send invites through the API.